Validation comes before rating, or pricing, when Claude prepares an MGT small-business commercial insurance quote for a licensed agent. Leading up to that check, Claude classifies the business, collects only the information the requested product requires, and produces a draft quote. This sequence is MGT's quoting process for the chosen product, and Claude carries it out through the MGT Quoting plugin from the Claude marketplace.